**Q: What sentence starters do students see on the social studies worksheets, and how is the vocabulary list built?**

The worksheet template in Anthropic's `k12-lesson-differentiation` skill prints two supports under the line "You can use these sentence supports:"

- "This source shows ___ because ___. This matters because ___."
- "My strategy was ______ because ______."

Both appear in the Vocabulary section near the top of each tier's worksheet. The vocabulary list itself comes from `from_shared: vocabulary`. The renderer formats the term–meaning pairs on its own, so the skill tells Claude never to type a pipe-character table into a `text` field.